**Q: When the head agent in the Research Desk asks for analysts, what actually receives that request and starts the sessions?**

The orchestrator does, in `src/lib/orchestrator.ts`. In the Research Desk workshop app (anthropics/cwc-workshops), the head of research agent has a custom tool named `dispatch_analysts`. The orchestrator watches the head's session from the server side and answers those tool calls, using the Claude Managed Agents `requires_action` mechanism together with custom tools.

Its answer is a fan-out: the server starts one analyst session per ticker. Concurrency is bounded, and the session fan-out code is in `src/lib/analysis.ts`. Dispatch progress appears inline in the Desk chat, and every session links to the Console.